A failed signature check on a checkpoint of the beta Access Transparency transparency log counts as a verification failure, and it belongs in a report to Anthropic support or your Anthropic account representative. Checkpoints are the signed statements that commit to the log's entries. Seeing a key in the Compliance API's `GET /keys` response is not enough to trust it. A key has no legitimacy unless it appears in the list Anthropic keeps outside the API, the published key fingerprints table.